A fitness-tracking app's developer has a text box where teammates type requests such as "Review the auth module". The agent's session already exists, but he doesn't know how the typed text is supposed to reach it.

Claude Managed Agents receives input as events. The Python SDK method `client.beta.sessions.events.send` takes the session's ID and a list of events, and a `user.message` event holds the words as text content blocks:

```python
client.beta.sessions.events.send(
    session_id=session.id,
    events=[
        {
            "type": "user.message",
            "content": [{"type": "text", "text": "Review the auth module"}],
        }
    ],
)
```

`session` is the object that `client.beta.sessions.create` returned. The app should open the session's event stream before making this call, because the stream delivers only events that happen after it opens. If the job were one checkable deliverable, the kickoff would be a `user.define_outcome` event instead, never both.